`examples/support-desk/example-run/plan/PLAN.md` is a file in the GitHub repository anthropics/single-agent-loop-kit. Titled "Single loop plan", it was written by an audit dated 2026-10-08 of the support-desk example, the system of a made-up retailer. The plan gives a verdict for each subagent, describes the eval and sets out the worklist of changes. It was edited after the run: the measured results and the result lines were removed. The README in the `example-run` folder has the command that prints those results from the recorded logs.